A team tuning a Claude-based meeting summarizer has an agent session write a generator that copies all eval output into an HTML page. They reason that the agent never reads the transcripts, since code does the copying.

They are half right. In a hillclimb, Claude Platform's loop of proposing changes and rescoring them, the proposing session reads no transcripts itself, so a custom results page beyond `report.html` is indeed built with a script. The script is no shield, however. The session opens the finished page to check it, and at that moment it reads whatever was embedded. Any held-out content, meaning material from the test split reserved for scoring, would leak through that check. The summarizer's generator must therefore emit links to test-split transcripts, artifacts and judge explanations and keep their contents out of the page.